**Q: I'm about to roll out the setting that disables local Code sessions in Claude Desktop on 3P. A few people have sessions open right now, and some have routines that run on their machines. What happens to those?**

Once `disableDesktopLocalSessions` is set in the managed configuration, a Code session already running on the device ends at its next message or later. After it ends, it cannot be resumed, so warn people before you deliver the change.

Code routines that are set to run on the device are held for as long as the key is set. The key applies to local Code sessions, WSL included, and has been available since version 2.42304.0. Chats and tasks keep running on the device.